The `aesthetic_guidelines` element of `BUILD_PLAN_TEMPLATE.md`, in the archived anthropics/riv2025-long-horizon-coding-agent-demo repository, defines a project's visual design system. It covers the color palette, typography, spacing scale, border radii and shadows, component styling, animation and transitions, icon style, and accessibility requirements (contrast ratios, keyboard navigation, ARIA). A tip advises being specific with hex values and pixel sizes, because, according to the template, the demo's agent follows exact specifications better than vague descriptions like "modern" or "clean".